**Making Claude Code hook notifications work inside tmux**

When a Claude Code hook returns a desktop notification and Claude Code is running inside tmux 3.3 or newer, the escape sequence needs tmux's permission to get through. Granting it for visible panes, and for all programs running in them, takes two steps. First, edit `~/.tmux.conf` so that it contains `set -g allow-passthrough on`. Second, have tmux reread the file by running this in a shell:

```bash
tmux source-file ~/.tmux.conf
```

The option being enabled is `allow-passthrough`.